**`memory_store_id` in `anthropic_beta_bedrock_memory_store`**

`memory_store_id` is the only required argument of `anthropic_beta_bedrock_memory_store`, a data source in the public beta Anthropic Terraform provider that retrieves a memory store (a named container for agent memories) on Amazon Bedrock. The argument is a String holding the ID of the store to retrieve, in the form `memstore_...`. The read-only attribute `id` is that same memory store ID.

```
Required
- memory_store_id (String)   memstore_...
```